An auction house's lot-description writer tracks only the fresh text it sends to Claude Haiku 5.5, so its developer is surprised whenever the history gets condensed "early." The local tally skips the standing instructions and everything served from the cache.

The feature doing the condensing is compaction at a token threshold on the Messages API, and it looks at the full prompt. In Anthropic's October 21, 2026 test on Claude Haiku 5.5, it ran at the first request whose whole prompt had reached the trigger, counting the system prompt, cache reads and cache writes. Three extra sessions with a 22,000-token system prompt and a 50,000-token trigger confirmed that the system prompt counts. The developer should total all of those parts and compare them with the trigger, which is 150,000 tokens by default and can go no lower than 50,000.